Two consultants at different clients both set `BETA_TRACING_ENDPOINT` in their shells to try Claude Code's detailed beta tracing, which sends logs and traces to that address. It works for Amara and is dropped for Luis. Both run v2.1.251 or later.

The difference lies in each client's managed settings. From v2.1.251, Claude Code removes a developer-set `BETA_TRACING_ENDPOINT` whenever a managed setting decides where logs or traces go. Examples are a generic endpoint or credential, a logs or traces endpoint or credential, and an `otelHeadersHelper`. Luis's client sets the generic `OTEL_EXPORTER_OTLP_ENDPOINT`, so his variable goes away.

Amara's client sets only `OTEL_EXPORTER_OTLP_METRICS_ENDPOINT`. A metrics-only endpoint or credential doesn't trigger the removal, so her value stays. These rules aren't the ones for sessions that export to the Enterprise Admin Console's collector.